Two teams replace their fixed thinking budgets with adaptive thinking in the Claude API on the same day. One stays on Claude Sonnet 4.6, and the other upgrades to Claude Opus 5.6 in the same change. Only the first team can undo the thinking change on its current model. Claude Sonnet 4.6, like Claude Opus 4.6, still accepts the deprecated `"enabled"` thinking type, so `budget_tokens` can be put back between turns at the cost of one prompt cache miss. Claude Opus 5.6 belongs to the Claude 4.7 and later group, which rejects `"enabled"` and therefore has no rollback to extended thinking.